So that Claude can learn about a business during setup, an example session for Anthropic's Small Business plugin has it collect five answers. They are a one-line description of the business, a headcount that includes the owner, the three biggest headaches, the tools in daily use, and a check-in preference among daily, weekly and only on request. Asking these singly rather than in a batch is a happy-path pass criterion of the smb-onboard skill.